**Where code execution tool errors appear in a Claude API response**

When a call to the code execution tool hits a tool error, the report is nested inside the tool result block. The outer block keeps its usual `type` and its `tool_use_id`, which identifies the call. The difference is in `content`, which holds an error type and an `error_code` in place of command output. For a Bash call, the inner `type` to look for is `bash_code_execution_tool_result_error`, as the `content` value below shows:

```json
{
  "type": "bash_code_execution_tool_result_error",
  "error_code": "unavailable"
}
```